**Troubleshooting: the terminal shows no status for a Claude Code session**

*Background.* A terminal that implements the OSC 7501 Program Status Protocol can display whether each interactive Claude Code session is working, waiting on you, or done. Claude Code has no switch for this feature. Your terminal's own documentation tells you whether it implements the protocol and where the status appears.

*Symptom.* The terminal implements the protocol, yet a session shows no status.

*Cause 1: Claude Code is too old.* Status reporting requires v2.1.295 or later. Check from your shell:

```bash
claude --version
```

*Cause 2: the session runs inside tmux.* There, Claude Code asks tmux about protocol support and does not check the outer terminal. Turning on tmux's `allow-passthrough` option does not change this. Start the session outside tmux.

*Cause 3: it is a background session.* Attach to the session to see its status in your terminal, or read its row in agent view. Reporting status while you're attached needs Claude Code v2.1.326 or later. A session can keep running an earlier version after you update; in that case restart it from your shell, substituting the session's ID:

```bash
claude respawn <id>
```

*Cause 4: `CLAUDE_CODE_DISABLE_TERMINAL_TITLE` is `1`.* With this variable set to `1`, Claude Code skips the check for protocol support and reports no status at all. Unset the variable.

Check each of the four causes, since more than one can apply to the same session.